**Targeting Bedrock's Invoke API from a commerce-agents SDK runtime**

AWS Bedrock offers two targets for the shopping and merchant agents in Anthropic's commerce-agents repository: the Invoke API and the Mantle endpoint. A team that picks the Invoke API on the Agent SDK path authenticates through the AWS standard credential chain, identifies models with inference-profile ids, and can optionally supply `ANTHROPIC_BEDROCK_BASE_URL`. The one variable it must set is `CLAUDE_CODE_USE_BEDROCK`, with the value `1`.

```python
from merchant_agent_sdk import make_options

options, toolset = make_options()
options.env.update({"CLAUDE_CODE_USE_BEDROCK": "1"})
```